Daniel has inherited a customer support agent from a colleague who changed teams. He wants to see what kinds of tools the agent has been given, using the Terraform setup he already works in.

The Anthropic Terraform provider, which is in public beta and may introduce breaking changes, has a data source called `anthropic_beta_agent` that retrieves a Claude Managed Agents agent by `agent_id`. Its `tools` attribute is a read-only Attributes List with three nested variants:

```
tools
  agent_toolset_20260401  (Attributes)
  custom                  (Attributes)
  mcp_toolset             (Attributes)
```

To review the agent, Daniel goes through the `tools` list and checks each entry for these three variants: `agent_toolset_20260401`, `custom` and `mcp_toolset`. The first name carries its date suffix exactly as written, so his references must spell out `agent_toolset_20260401` in full.